**`teammateDefaultModel` (removed)**

`teammateDefaultModel` was removed from Claude Code in v2.1.234. If a value for it is still present, Claude Code ignores it. To choose the model for a teammate in an agent team, the experimental feature where a lead session coordinates other sessions, name the model in your prompt instead, for example by adding "Use Sonnet for each teammate."